**Forum answer: "We're on Scale and Claude Fable 5.1 input tokens keep running out"**

Your ceiling on the Claude API is 13,000 requests per minute (RPM), 4,000,000 input tokens per minute (ITPM) and 800,000 output tokens per minute (OTPM). For readers on lower tiers, Build gives 10,000 RPM, 1,500,000 ITPM and 300,000 OTPM, and Start gives 4,000 RPM, 500,000 ITPM and 100,000 OTPM.

You mentioned sending overflow to Claude Fable 5. That won't help: Fable 5.1 and Fable 5 share one set of limits, and any limit increase or workspace rate limit is shared too. Claude Fable 5.2 is different, with its own set at identical numbers. If you move load there, do it gradually, because every model has its own ramp limit, a cap on how fast token usage on that model can grow. Claude Mythos 5.2, Mythos 5.1 and Mythos 5 are not covered by the Fable figures; those three share limits of their own.

Try prompt caching before anything else, since it raises throughput without a higher limit. Good candidates are system instructions and prompts, large context documents, tool definitions and conversation history. The effect can be large: with a 2,000,000 ITPM limit and 80 percent of input read from cache, 10,000,000 total input tokens could pass each minute, 2M uncached and 8M cached. Cached tokens are still billed, at the cache read rate, which is a fraction of the base input price.

If caching isn't enough, limits above Scale belong to the Custom tier. Contact sales through the Rate limits page in the Claude Console. On Claude Platform on AWS or Claude Models on Google Cloud (Anthropic managed), use **Request higher limits** on that page if you see it.